**Q: Primary outcome is change in blood pressure. What model does the clinical-trial-protocol skill use?**

A mean change in blood pressure is a continuous endpoint, and for a continuous primary efficacy endpoint Anthropic's clinical-trial-protocol skill (anthropics/healthcare repository) specifies ANCOVA, analysis of covariance. The model has this form:

```
Y = Treatment + Baseline_Value + Age + Sex + [Stratification_Factors] + Error
```

The outcome `Y` is modeled on treatment while adjusting for the baseline value, age, sex and the trial's stratification factors, which fill the bracketed placeholder. The protocol reports least squares means, the treatment effect as a difference, its 95% confidence interval, a two-sided p-value and the effect size.